The debt schedule in the 3-statement-model skill's formula reference, in Anthropic's anthropics/financial-services repository, rolls the debt balance forward through new borrowings and repayments and calculates interest on the average balance. It attaches a caution about circularity: use the beginning balance to avoid it, or iterate if circular references are enabled.

```
Beginning Debt Balance
+ New Borrowings
- Repayments
= Ending Debt Balance

Interest Expense = Avg Debt Balance × Interest Rate
  (Use beginning balance to avoid circularity, or iterate if circular refs enabled)
```